**Giving Claude access to agency systems in Claude for Government**

To let Claude reach an agency's own systems, a Claude for Government administrator does not have to repeat the setup product by product. One definition is enough, and the administrator then picks which products it applies to, out of all the products. Nothing is defined by default. These definitions are made in the **Connectors** setting, which the admin portal's **Config** page lists under Integrations.